# A conversation about budgets and thinking controls on Claude Haiku 5.5

*Two engineers are reading an agent configuration written for Claude Haiku 4.5.*

**Mira:** This config sets `budget_tokens` for thinking. What number should I use on Claude Haiku 5.5?

**Tomas:** None. That setting belongs to manual extended thinking, and Claude Haiku 5.5 responds to it with an error. Take it out and move to adaptive thinking, where the model works out for itself whether to think and for how long.

**Mira:** Then how do I keep the quick steps quick?

**Tomas:** Set `effort`. It's optional, and it trades response quality against speed and cost.

**Mira:** Couldn't I switch thinking off altogether?

**Tomas:** You can, provided effort is `high` or below. The setting is `thinking: {"type": "disabled"}`. For tuning quality against speed and cost, though, `effort` is the better control on Claude Haiku 5.5.

**Mira:** My trial run returned `thinking` blocks, but our debug view showed no reasoning text.

**Tomas:** That's another difference from Claude Haiku 4.5. Claude Haiku 5.5 omits the thinking text unless you ask. Give `thinking.display` the value `"summarized"` and you receive a summarized version.

**Mira:** Last one. The agent loops over many steps, and I want the model to know how much room it has.

**Tomas:** Don't count on context awareness tags, because they aren't injected on Claude Haiku 5.5. That also changed from Claude Haiku 4.5. When an agentic loop needs an explicit budget, the feature to use is task budgets. Note in the config that it's in beta.